A CI step for a mobile banking app asks Claude to write release notes and finishes in about two minutes. The developer sees no reason for its Claude API access to stay valid long after that, and wants to shorten it.

With Workload Identity Federation, the lifetime is set on the federation rule, the Claude Console resource that maps an identity provider's JWT to a service account and mints the access token. The field is `token_lifetime_seconds`. It accepts values from 60 to 86,400, which is one minute to one day, and it defaults to 3,600, or one hour. Setting it to 300 on the release-notes rule gives five-minute tokens. Because a single issuer can have many rules, another workload from the same identity provider can have its own rule with a longer lifetime.